**Before I add the Deepline plugin to Claude, are there any caveats in its listing that I should know about?**

Two are stated in the Deepline plugin's Claude marketplace listing. The first is that plan comparisons may promote Deepline's paid plans, so a comparison of plans could steer you toward a paid option. The second concerns outreach: the unsubscribe rules of your sending platform apply to outreach. In other words, whatever platform you use to send messages sets the unsubscribe rules, and those rules still hold when Deepline is part of your prospecting workflow.